**Q: What kind of work does Panther mostly give Claude, and what does Panther think Claude is good at?**

Panther, a security monitoring platform for the cloud, uses Claude predominantly for agentic tasks, according to Anthropic's case study. The focus is on interactive analysis, correlation and resolution of security alerts. Founder Jack Naglieri points to one strength: "Claude is especially great at reasoning when several data points are presented that provide context for why a behavior is happening and who is involved." That judgment is Naglieri's, who identified Claude 3.5 Sonnet as the model Panther used for more sophisticated analysis. Panther reaches Claude through Amazon Bedrock.